The wedding is over, the thank-you cards are sent, and Elias no longer needs the Claude project where he worked out seating charts and speeches. He'd like it out of the way but not gone, since his sister is getting married next year and may want to borrow ideas.

He can archive it in three steps:

1. Navigate to the project.
2. Click the three dots ("..." button) in the upper right corner.
3. Confirm that he wants to archive the project.

Afterward the project sits at the bottom of his main projects list, and its conversations can still be opened. If he later decides to delete it, he'll need to unarchive it first, because an archived project can't be deleted.